Omar runs a Model Context Protocol (MCP) server that requires sign-in. He has feedback on how an inspection tool handles the login step and cannot tell whether the tool's builders work on authentication alone or with another community group.

The MCP Inspector V2 Working Group (WG), which builds the redesigned Inspector, coordinates with four related groups:

- The SDK WG is involved because Inspector Core, the shared-code layer, consumes the TypeScript SDK, so SDK V2 adoption needs coordination.
- The MCP Apps WG shares ground on client/app ergonomics and inspection workflows.
- The Authorization IG relates to the authentication flows Inspector exercises when connecting to protected servers.
- The Registry WG relates to the discovery and metadata surfaces Inspector presents to users.

Omar's topic sits where the Inspector V2 WG meets the Authorization IG, so his feedback concerns both groups.